The `output-300k-2026-03-24` beta header behaves differently across two Sonnet versions. On Claude Sonnet 5.5 it lifts the output limit for batch requests. On Claude Sonnet 5.6 it does nothing, so the standard limit still applies, and a request that sets `max_tokens` (`maxTokens` in Java and PHP, `MaxTokens` in C# and Go) above that limit returns an error. Applications that send the header must keep their batch output within the standard limit on Claude Sonnet 5.6.